Suppose an administrator sets a cleanup period on a computer through Claude Code's managed settings. From v5.11492.0 (2026-11-12), Claude Desktop followed that value if no server-managed setting supplied one and the user's own period was not shorter. The user's default is 30 days. The rule does not apply in third-party deployments. The key in question is `cleanupPeriodDays`.